The config profile page is one of the outputs of the `onboarding` skill in the Claude for Manufacturing plugin. It is an HTML artifact in the plugin's house style, defined in `shared/artifact-style.md`, and it serves as the plant's own readable record of its setup. The page is a rendering of the `## Plant context` memory block, so it is regenerated rather than edited by hand. For each commercial rate it shows the rate's state, who gave it and the date, and it never renders the rate's value.